**Meeting minutes: transcript analysis project, September 9, 2025**

*Present:* backend lead, infrastructure lead, product owner.

**1. Context size.** The product owner wants Claude to read a full season of podcast transcripts in one request. The backend lead reported that Claude Sonnet 4 had received beta support for a 1M token context window on August 12, 2025. A context window is the amount of material, counted in tokens, that the model can work with at once. The product owner accepted the beta status for a pilot.

**2. Platform.** The infrastructure lead had earlier ruled out Vertex AI, because the August 12 launch covered only the Claude API and Amazon Bedrock. That objection was withdrawn: the 1M window reached Vertex AI on August 26, 2025, two weeks afterward. On the same date, Anthropic increased rate limits on the 1M window for Claude Sonnet 4 on the Claude API. The group chose the Claude API for the pilot.

**3. Client language.** The ingestion service is written in C#. A C# SDK had launched in beta the previous day, September 8, 2025, at `anthropics/anthropic-sdk-csharp` on GitHub. The PHP SDK (`anthropics/anthropic-sdk-php`, beta since August 27, 2025) was noted for the public website.

**4. Backfill risk.** Loading years of episodes at once would raise usage sharply. The backend lead cited the August 11, 2025 notice that acceleration limits on the API might give some customers 429 (`rate_limit_error`) errors after such a rise, where similar cases had earlier returned 529 (`overloaded_error`).

**Actions.** The backend lead will evaluate the beta C# SDK. The infrastructure lead will stage the backfill and make the monitoring report 429 errors as well as 529.